A technical writer has opened the XML inside a reviewed Word manual and wants to tell which words a colleague struck out and which ones were added.

In a `.docx` file's XML, tracked changes have their own tags, as the docx skill in Anthropic's claude-agent-sdk-demos repository explains: `<w:ins>` marks an insertion and `<w:del>` marks a deletion. The skill's examples show how the text is held. A `<w:r>` element is a run of text. Deleted text sits in `<w:delText>` inside such a run, while normal or inserted text sits in `<w:t>`. This fragment from the skill's example replaces 30 with 60:

```xml
<w:del><w:r><w:delText>30</w:delText></w:r></w:del><w:ins><w:r><w:t>60</w:t></w:r></w:ins>
```

Reading it, the writer can see that "30" was deleted because it is wrapped in `<w:del>`, and "60" was inserted because it is wrapped in `<w:ins>`.